**My understanding is that the Qlane plugin for Claude can check work I haven't committed yet, before any pull request exists. Is that accurate?**

That is accurate. The Qlane plugin includes a component named `test-local-changes`, which tests uncommitted local changes before a pull request is opened. The plugin's Claude marketplace listing describes two steps. First, the component asks Qlane to plan what should be tested for the current diff. Then it exercises those planned cases against the running app by driving the browser. So although Qlane is listed as AI QA (quality assurance) that runs an app in a browser on every pull request, `test-local-changes` brings browser testing to an earlier point in the work.